Adopting async tools in Claude Managed Agents (beta), which let an agent work while tool calls run, involves two preparations. The first concerns the client: every tool call that waits on you, meaning it needs your confirmation or result, has to be answered when its event arrives, so an existing client might need an update. The second is planning for safe use before you build. That planning matters most where a tool takes a risky step, for instance a deploy or a payment.